**The `for _reentry in range(5):` loop in the Claude Cookbook zoom tool**

`for _reentry in range(5):` is the outer loop that the Claude Cookbook zoom-tool notebook (Anthropic Python SDK, published November 22, 2025) uses for paused turns, meaning long turns that the Claude API stops server-side with `stop_reason == "pause_turn"`. Each pass creates the beta tool runner, iterates over it, calls `runner.until_done()`, and breaks unless the turn was paused.

```python
for _reentry in range(5):
    runner = client.beta.messages.tool_runner(
        model=model,
        max_tokens=8192,
        tools=[zoom],
        messages=messages,
        max_iterations=20,
    )
    for message in runner:
        ...
    final = runner.until_done()
    if final.stop_reason != "pause_turn":
        break
    # paused: rebuild messages from the transcript so far
```

The `range(5)` bounds re-entries, as `max_iterations` bounds the tool loop.